# Briefing: Admin Automation and Video SDK Operations in Rivet

**Subject.** This briefing covers two scenarios from the rivet-sdk skill of the partner-built Zoom plugin in the anthropics/knowledge-work-plugins repository, with attention to their client modules and credentials.

**ISV admin automation service.** The scenario, whose name refers to independent software vendors, is built on `UsersS2SAuthClient` and `MeetingsS2SAuthClient`. A third module, `AccountsS2SAuthClient`, can be added but is optional. Authentication is S2S OAuth, the server-to-server model that all three class names carry.

**Video SDK API operations and recording.** A single module, `VideoSdkClient`, serves this scenario, and it authenticates with a Video SDK JWT. The workflow has three parts:

1. Sessions are created, listed and managed.
2. The recording, BYOS and report endpoints are managed.
3. The application reacts to webhooks about sessions and recordings.

**Credential warning.** The two scenarios use different credential models, one OAuth and one JWT. For the Video SDK scenario, the skill names use of the wrong credential type as a risk, and it frames the mix-up as an OAuth client versus the Video SDK key and secret. A developer moving from the admin service to the Video SDK workflow is therefore changing authentication model as well as module.

**Upgrade warning.** The second Video SDK risk arises after upgrades. Fields in the recording and BYOS endpoints can change, and ignoring those changes is the hazard that the skill lists.